A mechanical engineer at a small firm has designed a new folding hinge and wants to know whether anyone has patented something like it. Her keyword searches keep missing documents because other inventors call the same parts by different names.

Patlytics, a plugin listed in the Claude marketplace for prior art, claims and portfolio search, is aimed at this problem. According to its listing, it brings concept-level, AI-native patent search into the assistant, and the search is semantic rather than keyword-based. Semantic search matches on meaning, so the engineer describes the invention in plain prose instead of guessing at exact terms. She adds it through the "Add to Claude" link on the marketplace page. Access is limited to existing Patlytics users, so she needs her own Patlytics account.